Every speed measure gets a quality measure alongside it: that is the rule for the baseline that Anthropic's Applied AI team teaches engineering organizations to take. In such a baseline, no speed measure stands alone. The instruction on how to build it is part of an on-demand session about the software development lifecycle, the Anthropic webinar titled "From Claude Code to an AI-native SDLC".